The quarterly tax estimate produced with the tax-season-organizer skill in Anthropic's small-business plugin leaves out eight items. They are state and local income taxes, the qualified business income (QBI) deduction, the home office deduction, vehicle deductions, depreciation / Section 179, retirement contributions (SEP-IRA, Solo 401k), the health insurance deduction for the self-employed, and prior-year net operating loss carryforward.